**Replacing one-off setup commands with reviewed files**

A team running a travel-itinerary service set up its Claude agents with ad-hoc commands. The resulting IDs live in a spreadsheet, and nobody can review a configuration change before it happens.

The recommended flow for Claude Managed Agents is `ant apply`, a command of Anthropic's `ant` CLI that needs version 2.18.0 or later. It covers agents, environments, skills, memory stores, vaults and deployments. Each resource is one file in the repository, or one directory in the case of a skill.

```sh
ant apply agents/planner.md environments/cloud.yaml
```

The command prints a plan, creates or updates whatever differs, and records each resource's ID in `claude-lock.json`. The team commits that file, which replaces the spreadsheet. The first run writes it where the command is run, so they use the repo root. Later runs read it to update the same resources instead of creating duplicates.